How much was spent on ads for a mobile app or game is a question that a user can bring to Claude when the spending is on Snapchat, TikTok, Meta or Google Ads. Asking does not alter the advertising: the plugin involved is read-only and, by its listing's account, never changes campaigns or budgets. That plugin, found in the Claude marketplace, is called Seametric Mobile Analytics.